**Questions an Organization Owner asks before adding BioRender to Claude**

*What kind of integration is it?*
BioRender reaches Claude as a connector, and it relies on Claude's support for remote connectors. Through it, Claude can search BioRender's scientific templates, locate a user's BioRender files and draft figures.

*How do I add it for my team?*
On a Claude Team or Enterprise plan, the Organization Owner opens Organization settings > Connectors. The Add button there lets you browse every available connector. Find BioRender among them and add it for the team.

*Do we need to buy another license?*
No. Access to the BioRender integration carries no additional licensing and no setup fee. Drafting a figure does count toward a user's BioRender AI usage, while searching is free on all BioRender plans.

*What does each team member need?*
Each person needs an active BioRender account and has to log in with their own BioRender credentials, which authenticates the connection. In some workplaces an admin also needs to turn BioRender on before people can use it.

*Where are the technical details?*
BioRender's MCP Server Documentation covers the technical details of the integration, along with further information on accessing it.